The marketing team at a beverage company wants to show unreleased packaging to an outside design studio, and it asks the in-house lawyer for a confidentiality agreement first. For the lawyer, this is an NDA (non-disclosure agreement) request from a business team. The `/legal-response` skill in Anthropic's Legal Productivity Plugin handles it through the inquiry type `nda` or `nda-request`.

To tailor the response, the skill has Claude prompt for five details: the requesting business team and contact, the counterparty name, the purpose of the NDA, whether it is mutual or unilateral, and any special requirements. Here the lawyer would name marketing as the requesting team and the studio as the counterparty. An escalation check comes earlier and halts the templated reply if, for example, the counterparty is a competitor. The skill gives no legal advice, so qualified legal professionals should review the draft.